**I'm leaving my job next month, and we use Claude Enterprise. If I run my own data export before I go, will I have everything I worked on?**

Not everything. On a Claude Team or Enterprise plan, a member's own export, available once an owner has enabled "Allow members to export their own data", contains your own chats and links to the artifacts you own. The contents of files you uploaded are left out. The artifact links are the weak point for your situation: after you leave the organization, you may not be able to open them. Listing artifacts as links is still rolling out, so your export may still include artifact contents until the change reaches you.